**Resumable Messages on cloud platforms: before the first request**

Resumable Messages is in beta on the Claude API and on cloud platforms such as Amazon Bedrock (not in AWS GovCloud), Claude Platform on AWS and Microsoft Foundry. On a cloud platform, authenticate with that platform's credentials and learn its specific rules up front, because some of them prevent a lost resumption token or a higher cost. On the Claude API, an interactive CLI sign-in can supply the access token, and other credentials are available too.